**Q: Am I right that the client communications log in Claude for Legal's legal-clinic plugin only gets added to, case by case?**

Yes. `/legal-clinic:client-comms-log` logs a client communication in an append-only record, meaning new entries are added to it, and the record is kept per case. It is one of three client-work commands in the legal-clinic plugin of Anthropic's Claude for Legal. `/legal-clinic:client-intake` runs a structured intake with cross-area issue spotting. `/legal-clinic:client-letter` produces routine client correspondence from templates, and two skills sit behind it: client-letter and plain-language-letters. A letter it produces is, like every output of these plugins, a draft for attorney review.